`name` and `description` are the metadata of an Agent Skill on Claude Platform, and Claude relies on them when determining whether to trigger the Skill in response to the current task. This role makes them particularly critical. An author should make sure they clearly cover two things: what the Skill does, and when it should be used. At startup only this metadata is pre-loaded from all Skills; Claude reads `SKILL.md` only when the Skill becomes relevant.